Players of a mobile puzzle game report bugs to an agent that searches the studio's crash database. The database sits behind an MCP server that the studio's worker reaches through an MCP client, and when that server freezes, the agent goes quiet for a long stretch before it reports an error.

The delay comes from a missing timeout. On a Claude Managed Agents self-hosted worker (beta), a hung call to a wrapped MCP server becomes an error tool result only when a backstop fires, if the MCP client has no timeout of its own. The backstop depends on the SDK: the worker's tool call limit of 325 seconds in Python and Go, and the MCP SDK's default request timeout of about a minute in TypeScript.

The studio should set a timeout on its MCP client, so a frozen search doesn't have to wait for the backstop.